Don't reuse the key that was created with your bucket when you want to encrypt workspace data yourself. Create a separate one in Google Cloud KMS and register it with Anthropic, using the **Claude Platform** tab of the key instructions and halting before **Attach the key to a workspace**. Registration takes place in the Claude Console under **Encryption keys**. The result is a customer-managed key for Enterprise Frontier Safeguards, the beta feature, on Claude Models on Google Cloud (Anthropic managed).